`tool_decision` events, part of Claude Code's OpenTelemetry output, gained three fields in version 2.1.301. Two of them, `classifier_verdict` and `permission_mode`, let decisions made by the auto mode classifier be told apart from permission rules. The third, `classifier_category`, names the built-in rule that a classifier block matched, and it comes with a condition, since it is added only when this variable is set:

```
OTEL_LOG_TOOL_DETAILS=1
```